Building Readiness is the lowest band in the scoring guide for the readiness matrix in Anthropic's Enterprise AI Transformation Guide, covering totals of 8-15 points across eight dimensions that are each scored from 1 to 6. The guide sets an order of steps for an organization in this band: it should secure executive sponsorship and establish governance first, and only then launch 1-2 narrow pilots.